Months of tuning have gone into the agent that triages failed builds for an open-source database project. A maintainer tracks its revisions in a wiki table, which has fallen behind, and she wants the real list in her Java admin tool.

Claude Managed Agents already keeps that history, because every update that changes an agent creates a new immutable version. The Java SDK exposes it in the beta namespace as `client.beta().agents().versions().list(agent.id())`. Calling `.autoPager()` on the result lets a for-each loop go through all versions.

```java
int count = 0;
for (var version : client.beta().agents().versions().list(agent.id()).autoPager()) {
    System.out.println("Version " + version.version() + ": " + version.updatedAt());
    count++;
}
System.out.println(count + " versions in total");
```

The argument is the agent ID. Agents are persistent and referenced by ID, so the tool can pass the ID that was stored when the agent was created.